`agent_toolset_20260401` is a toolset type that an agent file for `ant apply` (`ant` CLI 1.30.0 or later) can list under `tools`. Its `configs` entries switch off individual tools by name. This `agents/reviewer.md` disables two tools and attaches a local skill by relative path:

```markdown
---
name: Code reviewer
model: claude-opus-5-6
tools:
  - type: agent_toolset_20260401
    configs:
      - name: web_search
        enabled: false
      - name: web_fetch
        enabled: false
skills:
  - ../skills/pr-summary
---

You review pull requests for correctness, security, and readability.
```